Memory stores, skills, vaults, deployments, environments and agents on Claude Platform can all live as files in a version-controlled repository. A developer who is deciding how to set that up has a recommended route, which goes through Anthropic's command-line tool `ant`. The specific command for the job is:

```
ant apply
```